**`ccr_channel_manager_added` and `ccr_channel_manager_removed`**

These two Compliance API activity types, returned by `GET /v1/compliance/activities`, cover per-channel management of Claude in Slack. `ccr_channel_manager_added` records an org owner or admin assigning an organization member to manage the Claude-in-Slack configuration of one Slack channel. `ccr_channel_manager_removed` records an owner or admin removing that assignment. Both types carry the same identifying fields:

- `user_id`: the member's tagged ID.
- `slack_channel_id`: the channel, such as "C01ABC...".
- `slack_team_id`.
- `agent_id`: the channel's Claude agent (cagt_...) that the assignment is recorded against.